A due-diligence startup wants an agent to comb through hundreds of supplier filings, and the developer assumes every helper agent must be written and registered in advance. With dynamic workflows in Claude Managed Agents (beta header `managed-agents-2026-04-01`), that step is optional. In a workflow run, the session's agent writes a workflow that spreads a large job over many threads, each a context-isolated event stream. Every thread runs one of two kinds of agent: one listed in `workflows.predefined_agents` of the `multiagent_20261001` block, or one that the workflow itself defines. When no list is supplied, the workflow defines every agent it runs. The developer doesn't create the threads either, because the server creates session threads for the run as the workflow needs them. The startup can begin with no list and add a specialist to `workflows.predefined_agents` later.